**8192 characters: the Managed Agents vault refresh token limit**

A refresh token held in a Managed Agents vault could be up to 8192 characters long after the limit was raised on 2026-09-04. The same release addressed Terraform state, where write-only arguments kept vault credential secrets from being recorded. The release that reported both changes was Anthropic Java SDK 2.61.0.